A game developer keeps several Claude Code subagents. One of them waits on long asset builds between steps, and she wants only that one to hold its cached context longer, leaving the quick ones alone.

A subagent can choose the prompt cache time to live (TTL), the idle gap that cached content survives, for its own requests. In that subagent's definition she sets the `cacheTtl` value inside the `experimental` frontmatter field to `1h`. This requires Claude Code v2.1.248 or later.

Two conditions can stop it from applying. Claude Code ignores a `1h` there while her Claude subscription is using usage credits. It also yields to higher-priority controls: `FORCE_PROMPT_CACHING_5M=1`, the `CLAUDE_CODE_SUBAGENT_PROMPT_CACHE_TTL` environment variable, and the `subagentPromptCacheTtl` setting all win over it. She should leave those unset if the per-subagent value is meant to decide.